**Q: How do I send everyone with our agency's email domain to one organization in Claude for Government? Click-by-click, please.**

Add a domain routing rule, which decides where people land at sign-in based on their email domain. In the Routing step of the tenant setup wizard, use the form:

1. In the **If** field, choose **Anyone with email domain**.
2. In the second field, pick the domain.
3. In the **Then place in** field, pick the organization.
4. Click **Add rule**.

The organization has to exist before you can route anyone to it. If the rule covers your own address, you are placed in that organization too, as a User, at your next sign-in, and you keep tenant administration.